**Code Review: Thresholds in an Evaluation Script for Claude Ticket Routing**

A pull request adds pass marks to a Python script that evaluates a support ticket classifier built on Claude Haiku 5.5 (`claude-haiku-5-5`). The submitted version applies one number everywhere:

```python
TARGETS = {
    "consistency": 0.90,
    "edge_case_accuracy": 0.90,
    "minimal_context_accuracy": 0.90,
    "non_primary_language_accuracy": 0.90,
}
```

**Consistency is set too low.** Classification consistency describes how consistently similar tickets are classified over time, and routing reliability depends on it. The benchmark is 95 percent or higher. Run the check periodically with a set of standardized inputs.

**The edge case mark is stricter than the benchmark.** For a test set of unusual or complex tickets, the standard aim is at least 80 percent routing accuracy.

**The minimal-context value is correct but needs its condition.** This is prompt efficiency, a criterion for situations where minimizing token count is crucial. Measure routing accuracy with varying amounts of context, and aim for at least 90 percent when only the ticket title and a brief description are supplied.

**The language check has the wrong shape.** Multilingual handling is expressed as a drop rather than a fixed floor. Measure accuracy in each language, and aim for a decline of no more than 5–10 percent for non-primary languages. The team should choose its limit from that range.

The revised version reflects these comments and uses the loosest end of the language range:

```python
TARGETS = {
    "consistency_min": 0.95,
    "edge_case_accuracy_min": 0.80,
    # Applies when minimizing token count is crucial:
    # ticket title plus a brief description only
    "minimal_context_accuracy_min": 0.90,
    # Benchmark range is a 5-10 percent drop at most
    "non_primary_language_drop_max": 0.10,
}
```